Someone at an e-learning company edited a permission in the key management service, and the service began refusing the encryption key that the company manages for its Claude organization. The on-call developer learned of it late and wants an incident to open and close by itself next time.

Organization webhooks, which are in beta, gained two matching event types on November 16, 2026:

- `external_key.failed` is sent when the organization's key management service keeps refusing a customer-managed encryption key.
- `external_key.recovered` is sent when the key works again.

The developer's webhook handler opens an incident on `external_key.failed` and resolves it on `external_key.recovered`. The failure event is tied to continued refusal, so the runbook should point the responder at the key management service first.